Anthropic's Enterprise AI Transformation Guide names four roles for an AI pilot team. A pilot lead owns outcomes and coordinates across functions. Technical resources handle implementation and troubleshooting. Business users provide domain expertise and test real-world scenarios. Executive sponsors remove organizational barriers and maintain stakeholder alignment.